`view=full` tells the Claude API's beta memory endpoints to include `content` in each `memory` or `memory_version` they return. On list operations this setting carries a limit: a page of results holds at most 20 items. List operations default to `basic`, so this cap is a consequence of a caller explicitly asking a list request for the `full` view.